**Image Edit and Video Generation in QuickDesign Compared**

The QuickDesign skill, published in the anthropics/claude-plugins-community repository, gives Claude two multi-reference command patterns. One edits a still image with nano-banana-2, and the other generates video with Seedance 2.0 R2V (reference-to-video). They share a mechanism: each accepts several photos through a repeatable `--reference-image` flag. They differ in what fills each slot and in the options that the example commands use.

| | Image edit | Video generation |
|---|---|---|
| Command | `quickdesign image generate --model nano-banana-2` | `quickdesign video generate --provider seedance` |
| `@Image1` | Avatar photo, for identity | nano-banana-2 edit, for action, pose and setting |
| `@Image2` | Product side photo, the hero | Raw product side photo, a pixel anchor |
| `@Image3` | Product top photo, for detail | Raw product top photo, a detail anchor |
| Aspect ratio | `--aspect-ratio 9:16` | `--aspect-ratio 9:16` |
| Resolution | `--resolution 2K` | `--resolution 1080p` |
| Length | Not used | `--duration 12` |
| Output | `-o ./edit.png` | `-o ./seg.mp4` |

Both examples also pass `--prompt` and end with `--wait`.

The first slot marks the main difference. In the image edit it holds the avatar alone, and the product is added from the other two photos. In the video it holds an edit in which the subject and product are already composited.

The product photos appear in both columns even though the video's first reference already shows the product. For UGC (user-generated-content style) product ads, the skill tells Claude to pass the edit and the raw product photos together, because the raw photos keep the product from drifting or hallucinating during 12 seconds of motion.